As generating code becomes cheaper, heading the wrong way becomes more costly, and how good the output turns out is determined by how good the plan was. That view explains why one team put a structured planning phase, built with Claude, ahead of code generation. It is the working thesis of CodeRabbit, the AI code review platform, as Anthropic reported it on May 27, 2026.